**Setting 600 seconds doesn't start a timer**

A developer caps waits at 600 seconds and expects the Claude API to cut them off. It won't: the number is passed on to Claude and nothing more, so your own code has to end the wait in time. The number is `max_wait_seconds` in the wait tool's declaration:

```json
{ "type": "wait_20261101", "name": "wait", "max_wait_seconds": 600 }
```

Placed in `tools` on a model that supports async tools, this entry spares Claude from repeated polling and from closing a turn empty-handed while slow work continues.